**Why an Anthropic SDK upgrade brings Claude API breaking changes**

Upgrading an Anthropic SDK or the `ant` CLI to its new major version (Go SDK 2.0.0 or Java 3.0.0, for example) makes parameters like `temperature` and old field names like `group_id` disappear from SDK types, CLI flags and CLI output. The reason is the API version: these releases send `anthropic-version: 2026-10-21` where earlier ones sent `2023-06-01`. Amazon Bedrock and Google Cloud clients switch as well. Bedrock calls to models numbered 4.6 or lower should stay on their current SDK version, since Bedrock offers `2026-10-21` only for Claude 4.7 and later.